**Q: I preferred how Claude Fable 5 patched just the lines that needed changing. Can I get that editing style back on Claude Fable 5.1, and where does the instruction go?**

You can for small and medium changes. Append this text to either the system prompt or the first user message:

```text
The number of tokens used to edit files is best minimized, all else being equal. Therefore, when it will not affect the end result, try to surgically edit a file rather than rewrite the entire thing.
```

With it in place, Claude Fable 5.1 behaves like Claude Fable 5 on changes of those sizes. Without it, Claude Fable 5.1 is more likely than its predecessor to rewrite a whole text file. Note the condition in the wording: it asks for a surgical edit only when the end result is unaffected.